**Two of our services update the same Managed Agents agent without passing `version`. Will the loser get an error if they collide?**

The collision itself produces no error. In Claude Managed Agents (beta), an update without `version` is unconditional: it applies regardless of the agent's current version. When two concurrent updates write to the same field, or the same key in `metadata`, the later value is the one kept, and neither caller is told.

A separate failure can still occur under load. If too many writes arrive at one agent at once, a request may fail with a 429 error. To detect conflicting edits, send the `version` you last read; the update then returns a 409 if the agent is no longer at that version.